**Q: I run Claude Code with a model ID that it doesn't recognize. After updating, my long sessions get compacted where they used to keep growing. What happened, and can I undo it?**

Claude Code 2.1.223 changed how auto-compact treats unrecognized model IDs. Sessions on such a model are now kept within the context window that Claude Code assumes for it. Before that release, these sessions were allowed to grow past the assumed window. The earlier behavior can be restored with this setting:

```bash
CLAUDE_CODE_DISABLE_UNKNOWN_MODEL_WINDOW_ENFORCEMENT=1
```

With the value set to `1`, a session on an unrecognized model ID can again grow beyond the assumed context window.